An operations analyst named Yusuf types "What did the eng team do with INC-2023-Q4-011?" into his company's report search. The top hit is the cybersecurity section, although he asked about engineers and the report has a software engineering section.

The search is hybrid, merging results from a vector index and a BM25 index, and for this query hybrid search alone might return the cybersecurity section first. The Claude Academy course "Claude with Amazon Bedrock" uses this exact query to show LLM-based re-ranking, a step that sends the merged results and the question to Claude for reordering. Claude can identify that a question about the engineering team should prioritize the software engineering section over sections that merely mention the incident. If the search's developer adds this step, Yusuf should see more relevant results at the top, after a longer wait.